Some inline shell scripts passed with `-c` can't be checked by Claude Code. If you want more of them flagged, even those where `rm` and `rmdir` never appear, Claude Code v2.1.299 and later offer a stricter option: set `CLAUDE_CODE_STRICT_INLINE_SHELL_RM_PROMPT` to `1`. Put it in the launching environment, such as your shell, rather than under the `env` key of a settings file. Also confirm that `CLAUDE_CODE_DISABLE_INLINE_SHELL_RM_PROMPT` isn't `1`, because that value cancels the stricter flagging.

```powershell
$env:CLAUDE_CODE_STRICT_INLINE_SHELL_RM_PROMPT = "1"
claude
```